**When Claude's reasoning comes back unreadable**

An application using extended thinking through the Claude API usually receives Claude's reasoning as text that can be read. On some requests that readable text is absent and a different kind of block arrives instead. The cause is that internal safety systems flagged Claude's thinking process for that response. The block delivered under these circumstances is called a redacted thinking block.